**Can a request setting make thinking text stream sooner?**

On Claude Opus 5.6 and Claude Sonnet 5.6, it cannot. When thinking text shows up late in a Claude API stream, the cause is the order of delivery: the reasoning finishes first, and its summary follows. The right response is to leave the stream open. An interface that needs something on screen in the meantime has two beta options. For a progress indicator, stream an estimated token count. For a description of the current work, swap summaries for thinking titles.